**Q: I'm new to Claude Managed Agents. My Python streaming loop approves my own custom tools fine. Will it also approve the built-in tools and MCP tools when they pause?**

No. The simple custom tool streaming loop, a single pass over `client.beta.sessions.events.stream(session.id)`, has a tool branch only for `agent.custom_tool_use` events, which are calls to tools that your code runs. Built-in tool calls and MCP tool calls have different event types, `agent.tool_use` and `agent.mcp_tool_use`, so that branch never sees them.

If those calls can pause for approval, for example under the `auto` permission policy, add a separate `ask` branch to the loop to answer them. Should nobody be watching the run, answer `deny`, and never answer `allow` to every paused call.